Task briefs in a Claude Managed Agents multiagent session (beta), meaning the messages a coordinator agent sends when it delegates, have to stand alone. The subagent receiving one sees none of the coordinator's conversation. A complete brief names the paths to work with, the constraints to respect and the format of the report expected back. For a document extractor, that could be the input file's path, an instruction to leave the source unchanged, an output path under `/mnt/session/outputs/`, and a request to report the path of the JSON file it wrote.